**Q: Why do `400` and `413` errors through our Claude apps gateway look different depending on the cloud provider?**

For upstreams other than `provider: anthropic`, the message depends on the error's shape. If it arrives in Anthropic's standard error envelope, the developer sees the upstream's own message, such as `prompt is too long`. Claude Platform on AWS, Agent Platform, and Microsoft Foundry return that envelope for model API rejections.

An error in the provider's own shape becomes a `capability_rejected:` token. When the gateway can't classify the rejection, it shows `upstream rejected the request` on a `400` or `request too large for this upstream` on a `413`.

Keeping the cloud upstream's message, or substituting the token, requires gateway v2.1.233 or later.